Sketching a roadmap for an internal monitoring panel, a developer at a parking-payments app lists three features: organization events, conversation text and uploaded files. The only credential available is a Console Admin API key (`sk-ant-admin01-...`), made in the Claude Console.

Just the first feature is possible with that key. Within Claude's Compliance API, a Console Admin API key reaches two areas, each with a timing condition. It reads the Activity Feed if it was created while the Compliance API was on for the organization. It reads Safety Cases and Safety Notices if it was created while the Safety Cases API was available to the organization.

An endpoint that needs any other scope answers with 403 Forbidden, and that includes chats and files. Reading those takes a Compliance Access Key with `read:compliance_user_data`, a key type available only to organizations in a Claude Enterprise tenant.